**Compromised-tunnel response and unexplained CAs**

The compromised-tunnel response is required when nobody can account for a certificate authority (CA) under a Claude Enterprise MCP tunnel's **Certificates**. It applies even if the Owner revoked that CA. One entry for a CA that an install lost is considered accounted for, unless its key could be exposed. For a research preview tunnel in claude.ai, these instructions apply only on release 3.0.0 or later.